The TypeScript error-handling example in the best practices reference of Anthropic's mcp-builder skill wraps an MCP tool's operation in `try`/`catch`:

```typescript
try {
  const result = performOperation();
  return { content: [{ type: "text", text: result }] };
} catch (error) {
  return {
    isError: true,
    content: [{
      type: "text",
      text: `Error: ${error.message}. Try using filter='active_only' to reduce results.`
    }]
  };
}
```

On success it returns an object whose `content` array holds the result as text. On failure it returns an object with `isError: true` and a text item that combines `error.message` with a suggested next step, which in this example is trying a filter to reduce results.